**Q: I run a small online shop and keep flipping between tabs to see what's going on with my orders. What would the EasyPost plugin let me see inside Claude?**

According to its listing in the Claude marketplace, the EasyPost plugin brings shipping intelligence into Claude, and it names three things you can see without leaving the conversation: where your packages are, what you paid, and how your EasyPost account is set up. The listing also describes the plugin as "the fastest way to get a clear read on your shipping operation before you make your next move," which is the listing's own claim. All of this depends on connecting your EasyPost account to the plugin.